Code quality and best practices, potential bugs or issues, security concerns, performance considerations, and documentation and comments: these five areas are what a pull request gets checked for in the automated review workflow of anthropics/claude-cookbooks. The analysis is assigned to the code-reviewer agent, which receives the diff and changed files. Claude reaches that agent through the Task tool with `subagent_type: "code-reviewer"`, as Step 2 of the `review-pr-ci` command directs.